**Briefing for cluster operators: the CockroachDB plugin for Claude Code**

**What it is.** The CockroachDB plugin, found in the Claude plugin marketplace, gives Claude Code a direct connection to CockroachDB clusters. Users employ it to explore schemas, write SQL, debug queries and manage clusters.

**What checks it applies.** Safety hooks are built into the plugin, and they run at two moments. The first check comes before execution, when the SQL is validated. The second comes after an edit, when SQL files are checked. The marketplace listing says that the hooks exist to prevent destructive operations and catch anti-patterns.

**What it covers for running a cluster.** The plugin ships with structured skills grouped into operational domains. One domain, operations and lifecycle, addresses four tasks:

- cluster provisioning
- maintenance
- upgrades
- health reviews

**What it covers for security.** A separate domain, security and governance, addresses five topics:

- audit logging
- TLS certificates
- SSO/SCIM, where SSO means single sign-on
- CMEK encryption, where CMEK means customer-managed encryption keys
- compliance documentation

**How the parts differ.** The hooks and the skills have different roles in the plugin. Hooks inspect SQL, either ahead of execution or after a file edit. The skills in these two domains cover subject areas of cluster work, such as an upgrade or the handling of TLS certificates.